**Security wants our sandbox image trimmed. Before I delete packages, which ones can't go? The workers serve a self-hosted Claude Managed Agents server, some on Kubernetes and some not.**

Four packages stay in every custom image: Git, `curl`, `jq`, and ripgrep. Git must be version 2.38 or later, so check what your base image ships. Ripgrep is what the worker's `grep` tool searches with.

The Kubernetes images need a fifth: `nc`. The sandbox's startup checks use it there, and it has to support `-z`, `-w`, and IPv6, so confirm that the variant you install handles all three. That `nc` requirement is specific to Kubernetes, so it isn't on the list for your other images.